Halfway through a side experiment, a web developer named Luca decides the idea is a dead end. He had copied his Claude Code conversation to try it, and now he worries that the earlier version was overwritten when he switched over.

It wasn't. Luca used `/branch`, which copies a session and moves him into the copy. Its confirmation message lists two session IDs: one for the branch he entered and one for the session he came from. That original is not modified on disk, and it is still listed in the session picker, the interactive list that `/resume` opens when run with no argument.

To go back directly, he gives `/resume` the original's name:

```text
/resume <original-name>
```

If he never named the original, he can copy its ID from the `/branch` confirmation and pass that ID to `/resume` in the same way.